**Open Verification Portal** is the Claude Console control that an organization on Claude Platform on AWS uses to reach Anthropic's Verification Portal when it links an AWS account or Google Cloud project for user profiles. An admin or owner signs in from AWS with the **Admin** role and clicks it on the Grants or Programs page (platform.claude.com/settings/grants). Other organizations that create user profiles skip the Console: their admin or owner goes to **Linked accounts** at `portal.anthropic.com` and starts the link there. A link for an AWS account that needs Enterprise Frontier Safeguards or zero data retention starts from AWS instead.